Building an agent's evals from snapshots of live systems, instead of from hand-picked historical cases, depends on read access to live production data and ideally a snapshot method. Such access also brings forward production shadow mode, in which the agent runs alongside the team doing the work today. Separately, the security review path should be found and begun early, so it proceeds during the build and not at go-live. Anthropic's forward deployed engineering playbook names these two readiness items "data access" and "security and compliance."